A community garden's assistant assigns plots through a tool the developer wrote. She wants Claude Haiku 5.5 to weigh sunlight and waiting-list order before choosing, but her requests oblige it to call the tool, and the responses show no reasoning at all.

A forced tool call skips thinking on Claude Haiku 5.5. With `tool_choice` set to `any` or to a named tool, the response starts with the tool call. To let the model think first, switch to this value and say in the prompt when to use the tool, for example "Call the assignment tool once you have picked a plot":

```json
"tool_choice": {"type": "auto"}
```

Responses can then begin with `thinking` blocks. When her Messages API code returns the tool's result, it must pass those `thinking` blocks back unmodified along with the tool results.